Rewriting is what the makers of a hiking-trail guide want to avoid. Their Swift app already talks to a model through Apple's `LanguageModelSession` API, and the server that summarizes trail reviews is coded against the OpenAI SDK. They want Claude behind both.

Anthropic offers an integration for each side. The Apple Foundation Models library is a Swift package that exposes Claude through `LanguageModelSession`, so the app adopts that package. OpenAI SDK compatibility lets developers use Claude through the OpenAI SDK surface, so the server takes that path. Both share a limit: they present Claude through another framework's API instead of the Messages API directly, and neither is a general-purpose Messages API client. If the server later needs such a client, the team turns to one of Anthropic's client SDKs, available for Python, TypeScript, C#, Go, Java, PHP, Ruby and Rust (in beta).